**Two teams, two ways to version Claude Tag settings**

> Our infra group lives in Terraform, but the tooling group deploys config with a homegrown pipeline. Which approach suits each for Claude in Slack?

The infra group is the fit for Anthropic's Terraform provider. Terraform makes sense for Claude Tag when the rest of your configuration is already there and you want to read a plan before Claude's Slack settings change. Those changes then pass through the review you use for infrastructure.

For the tooling group, the recommended route is to sync settings from version control with the Claude Tag API, since they run their own pipeline. Both routes rely on that API, a beta available to Claude Enterprise organizations only.